**Is it safe to delete everything before a compaction block?**

*I believed the messages ahead of a `compaction` block were disposable. After deleting them, the final result of a slow async tool came back and the Claude Messages API rejected it.*

Those messages can hold an async call that's still open. Dropping them, or trimming history in any other way, removes the call from `messages`. Its late result (a result after the call's first one) then matches nothing, and you get the 400 ``unexpected `tool_use_id` found in `tool_result` blocks``.

Restore the messages from your own copy, including the call and its results. Without a copy, drop every result of that call. Claude won't receive that output unless a later tool call returns it, such as one that reports the work's status.